**Two `wait` calls came in together, one with `timeout_seconds` 30 and one with 900. How long do I block?**

At most 30 seconds, if you follow Anthropic's Python tutorial for an async tool loop on the Claude Messages API. `timeout_seconds` is the input through which Claude can shorten a hold, the period in which the loop leaves `wait` unanswered while a call runs. The smallest value among the wait calls wins. A 900 on its own would be capped at `MAX_WAIT_SECONDS`, which is 600, because the input can never lengthen the hold. A value that isn't an integer is ignored, and so is a missing one.

```python
limit = MAX_WAIT_SECONDS
for call in calls:
    timeout = call.input.get("timeout_seconds")
    if isinstance(timeout, int):
        limit = min(limit, timeout)
```

The hold ends sooner if a running call finishes.